`is_da_fdr_0.05` and `lfc_mean` are the two result columns that the PeakVI reference in the scvi-tools skill of Anthropic's Bio-Research plugin uses to filter differentially accessible scATAC-seq peaks. A peak counts as significant only when `is_da_fdr_0.05` is true and the absolute value of `lfc_mean` is greater than 1. Here `da_results` is the output of `model.differential_accessibility`.

```python
da_sig = da_results[
    (da_results['is_da_fdr_0.05']) &
    (abs(da_results['lfc_mean']) > 1)
]

print(f"Significant DA peaks: {len(da_sig)}")
```